An Admin API key (`sk-ant-admin01-...`) is a Claude Console credential for the Admin API, whose endpoints include the legacy Usage and Cost API. Individual Claude Console accounts can't create one. The account must first set up an organization in the Claude Console, which is done on the Organization settings page at `platform.claude.com/settings/organization`.